**400 "Compliance API not enabled" on the files endpoint, yet my key has the right scopes. Linked Console org, Enterprise Frontier Safeguards accepted. Why?**

That error means your parent organization's Compliance API is off. In that state, a linked Claude Console organization with Enterprise Frontier Safeguards can reach only the Activity Feed, the Transparency log, Safety Cases and Safety Notices, and flagged messages. Endpoints for users, groups, roles, chats, files, or projects fail, and the status code points to the cause:

- **400 "Compliance API not enabled":** the key carries the right scopes, but the parent has the API off.
- **403:** the call used a Console Admin API key, which can't carry those endpoints' scopes.

Switching to a Console Admin API key would therefore only change your error to a 403.